Marcus administers machines for a university research lab. A postdoc sent him a Claude Code plugin folder to roll out, and his habit is to install such things on a spare laptop and watch what happens.

For a mod, which is a plugin that runs code inside Claude Code as the user, he can see its abilities without running it. In his shell, he runs `claude plugin validate` on the plugin's directory:

```bash
claude plugin validate ./some-mod
```

Two kinds of output line describe the code:

```text
  ❯ ./register.js hooks: session.start, tool.call, ui.render{component=Pane} (default matcher key: plugin)
  ❯ ./register.js calls: $.fs.read, $.http.fetch, $.store.set, $.ui.open
```

The `hooks:` lines list the events the mod receives. The `calls:` lines list the methods it calls on the mods API, written `$` in mod code. Marcus should run this on Claude Code v2.1.323 or later, read every such line, and not approve a mod that fails the command.